**Memo to new engineers: our three Claude deployments and interleaved thinking**

Our agents run on Claude Platform on AWS, Amazon Bedrock (bedrock-runtime), and Claude Models on Google Cloud (Anthropic managed). They depend on interleaved thinking, in which Claude reasons about a tool result before its next call or its answer. Check this memo before assigning a model to a deployment.

Fourteen models have interleaved thinking available in all three places: Claude Fable 5.2, Fable 5.1, Fable 5, Opus 5.6, Opus 5.5, Opus 5, Opus 4.8, Opus 4.7, Opus 4.6, Sonnet 5.6, Sonnet 5.5, Sonnet 5, Sonnet 4.6 and Haiku 5.5.

*Claude Platform on AWS* offers exactly those fourteen, in the Messages API and in Managed Agents. No Mythos model is listed for the feature there.

*Amazon Bedrock (bedrock-runtime)* adds Claude Mythos 5.2 and Mythos 5.1, for sixteen models. Its availability is through the Messages API. Mythos 5 is absent from its list. Don't confuse this route with the one named simply Amazon Bedrock, which has a different list.

*Claude Models on Google Cloud (Anthropic managed)* adds Claude Mythos 5.2, Mythos 5.1 and Mythos 5, for seventeen models, and covers both the Messages API and Managed Agents.

An agent on Claude Mythos 5.1 can therefore interleave on the Google Cloud deployment or on bedrock-runtime. If it must also run in Managed Agents, the Google Cloud deployment is the one of our three that lists it.

Claude Opus 4.5 and Claude Haiku 4.5 are treated alike on all three platforms: interleaved thinking is in beta on the Messages API, and it works only with extended thinking, which is deprecated.